**Q: I was browsing anthropics/oncall-kit on GitHub and found a postmortem about 9% of tests silently not running for 3 days. Was that an actual outage?**

No. The file you found, `test-fixtures/corpus/postmortems/PM-INC-2005.md`, is a test fixture, meaning sample data stored in the On-Call Kit repository, and its heading marks it as invented: "Postmortem: INC-2005 silent coverage loss (FICTIONAL)". In the made-up scenario, pipelines stayed green while those tests stopped running, and a developer noticing was how the problem came to light. It lists two action items, tracking the executed-test count (done, 06-01) and considering an alert on a count drop (open). None of this records a real incident; it is fixture content under `test-fixtures/corpus/postmortems/` in a kit for putting Claude in a team's incident channel.